`stream.detachVideo(userId)` in the Zoom Video SDK for Web detaches a given user's video from the page, and its awaited result has two possible shapes: one element, or an array of elements. The video-rendering guide in the Zoom plugin for Claude handles both by testing the result with `Array.isArray(elements)`. An array gets `.remove()` called on every item, while a lone element gets `.remove()` called directly.

```javascript
const elements = await stream.detachVideo(userId);

if (Array.isArray(elements)) {
  elements.forEach(el => el.remove());
} else {
  elements.remove();
}
```